**`anthropic-beta` with more than one name**

The `anthropic-beta` header, which enables experimental features on the Claude API, can hold several beta names separated by commas:

```http
anthropic-beta: feature1,feature2,feature3
```

The header may also be repeated within one request, with a single name on each line. Because the Claude API reads every `anthropic-beta` header, the repeated form and the comma-separated form are equivalent there.